Re-render boundary logging records each moment at which a Claude API application intentionally renders its system prompt again. There are three such moments under preserved thinking, the check that models like Claude Fable 5.2 and Opus 5.5+ apply to replayed `thinking` blocks: a new conversation, a user-invoked reset, and a request after compaction that sends no thinking blocks. With these declared in the logs, a difference in `system` at one of them is recognisable as planned and is not chased as a bug.